**The missing one-tap approval**

Away from his desk, Jun follows a Claude Code session through Remote Control and approves tool calls with a single tap. Then a call to `grant_access` arrives without the quick action, and he gets the whole permission prompt to read. He suspects a glitch.

This is intended. The tool comes from a Model Context Protocol (MCP) server whose author set `_meta["anthropic/requiresUserInteraction"]` to `true` in its `tools/list` entry, which marks it as requiring explicit approval. Some surfaces, such as Remote Control and applications built on the Agent SDK, normally offer one-tap approval of tool calls. For a tool with this annotation, Claude Code withholds the one-tap action and shows the tool's full permission prompt, so approval comes from a person answering the prompt.

Jun reads the prompt and answers it, and he'll do so for every call that Claude makes to this tool.